**Q: We're running a self-hosted sandbox for Claude Managed Agents, and I'd love for the agent to query our internal fulfillment service. Do I need some separate server for the tool, and what could the tool reach?**

No separate server is needed. In Claude Managed Agents (beta), custom tools are tools executed by your own code, and the worker of your self-hosted sandbox can be that code. It receives the agent's `agent.custom_tool_use` event and posts back a `user.custom_tool_result`.

The tool's reach is the sandbox's reach, since the worker runs inside the sandbox. Whatever internal services, credentials and network egress you configured for the sandbox are available to the tool, and nothing beyond them is. If the sandbox can already talk to your fulfillment service, the tool can too.